Picture a control with a stored `accepted_risk` activity for which the Compliance API's Security posture endpoint returns `attestation` `null` and a `status` of `passed`, `matches_profile`, or `exceeds_baseline`. Your daily check keeps a stand-in record for it. On a later run the attestation appears as `failed_check_accepted_risk`, which resolves the record and means the accepted risk is in effect. That resolution calls for a single review flag. The record in this case is the row 9 placeholder.